A teaching assistant is writing setup notes for a lab and wants students to know whether refreshing their plugin catalog worked before they raise a hand. In Claude Code that catalog is called a marketplace, and the confirmation looks different depending on where the refresh is run, so the notes should show both forms.

At a shell prompt in a terminal, the command is:

```shell
claude plugin marketplace update <marketplace>
```

On success it prints `Updated marketplace: <name>`.

Inside a running Claude Code session, the slash command does the same job:

```text
/plugin marketplace update <marketplace>
```

This one shows `✔ Updated 1 marketplace`. A student who sees either line can retry the plugin install. If the install still reports `not found in marketplace`, the student should check the plugin's name against the **Discover** list in `/plugin`.